**How to generate a strict tool schema from Pydantic (Python, Claude Messages API)**

Strict tool use (`strict: true` on a tool definition) makes the input Claude writes match the tool's `input_schema`. If your validator, the code that checks each tool call, holds rules that a handwritten schema lacks, a call can match the schema and still be refused. "PE 46196" satisfies a plain string field and fails a rule requiring PE- and five digits. Keeping the rules in one place prevents that drift. Python validators are usually Pydantic classes, and TypeScript validators are usually written with Zod.

**1. Write the rules in a Pydantic class.** Each `# ...` marks omitted code.

```python
class StampRequest(BaseModel):
    model_config = {"extra": "forbid"}
    # ...
    pe_license_number: str | None = Field(pattern=r"^PE-\d{5}$")
```

**2. Generate the schema and turn strict on.**

```python
stamp_tool = {
    # ...
    "input_schema": StampRequest.model_json_schema(),
    "strict": True,
}
```

In the generated schema, `"extra": "forbid"` appears as `"additionalProperties": false`, which strict requires. The license field appears as an `anyOf` with two branches: a string with the pattern, or null.

**3. Check Claude's input against the same class.** Here `call.input` is the input Claude wrote.

```python
stamp_request = StampRequest.model_validate(call.input)
```

**4. Keep bounds out of the schema.** As of October 2026, strict tool use doesn't support `minimum`, `maximum`, `minLength` or `maxLength`, and a request whose schema contains one of them returns a 400 error. Enforce a range or length in a validator function, such as Pydantic's `@field_validator`, and state the bound in the field's description.